A form to complete, figures to collect from a dashboard, or a portal without a connector can each be delegated to Claude without installing an extension or doing any setup. The user's personal browser stays out of the arrangement, since nothing is shared from it unless the user decides otherwise. This handoff of web work is what Claude Cowork's built-in browser, in the Claude desktop app, provides.